The `pattern` field of a rule in Anthropic's hookify plugin for Claude Code uses Python regex syntax. Patterns are written as raw strings, and there is no need to escape them in the YAML frontmatter at the top of the rule file. A backslash sequence such as `\s` therefore appears exactly as it would in the regex itself, as in this line from the `/hookify` command file's example rule:

```markdown
pattern: rm\s+-rf
```